While tidying up team lists for the Model Context Protocol (MCP) project, Bronwen finds a role-holder who has not taken part in anything for a long time and never said goodbye. She asks whether a title lasts until its owner chooses to give it up.

It does not. SEP-2148, the MCP Contributor Ladder (created 2026-01-15, status Final and kept as a historical record), provides for involuntary removal in two cases: code of conduct violations and sustained non-participation. In either case a role may be revoked following appropriate review processes. The silent contributor could fall under the second case, but Bronwen should not simply delete the name, because revocation follows review. The voluntary alternative remains open to that person: notify relevant leadership, help transition ongoing work, and move to emeritus status, which recognizes past contributions.